Invezgo's connector supplies Claude with shareholder composition data for Indonesian stocks. The data identifies owners above 1% and owners above 5%, and it includes KSEI ownership by investor type. Insider transactions and shareholder relationships complete the group. The connector's Claude marketplace listing offers "Who are the biggest shareholders of BBRI?" as an example prompt, and its tools include above-one-percent and above-five-percent.